**Q: We use Claude Platform on AWS. When we enable retention for covered models, who handles the data, and at what level do we switch it on?**

Claude Platform on AWS behaves like the direct Claude API here. Retention for covered models, meaning Mythos-class models and similarly capable models that Anthropic designates, is configured at the workspace level. The retained prompts and outputs are handled by Anthropic under the same controls that apply to the direct API.

Don't confuse this with Amazon Bedrock, which is a different access route: on Bedrock, retained data stays in AWS. The configuration step matters only for organizations that currently use zero data retention.